**My workers mostly deal with environments, and I create agents once at setup. Do the data handling terms reach those calls too?**

Yes, both of them. The Claude Managed Agents data handling terms name three endpoints:

- `/v1/agents`
- `/v1/sessions`
- `/v1/environments`

All three share two statuses. For HIPAA they are not eligible, and that holds across all Managed Agents sub-features. For zero data retention (ZDR) they are also not eligible, with one exception: self-hosted Managed Agents under Legacy ZDR. Your environment calls and your agent setup calls are therefore under the same terms as session calls. Managed Agents is a beta API on the Claude API and Claude Platform on AWS, used with the beta header `managed-agents-2026-04-01`.